Samuel administers a gateway through which two hundred employees reach a Model Context Protocol (MCP) server holding the company's product manuals. Everyone gets an identical list of manuals, yet the gateway fetches a separate copy for each person. He wants to store it once.

Whether that is allowed depends on the `cacheScope` field of the `resources/list` result in the MCP 2026-07-28 schema. The value `"public"`, analogous to HTTP `Cache-Control: public`, declares that the response contains no user-specific data. Any client or intermediary, such as a shared gateway or a caching proxy, MAY then cache the response and serve it across authorization contexts, for instance to callers holding different access tokens.

Samuel checks a response, finds `"cacheScope": "public"`, and configures one shared entry. The other possible value, `"private"`, would forbid sharing across authorization contexts.